**Q: srt on Windows says one of my excluded credential paths is readable through an entry srt itself wrote. How do I get rid of it?**

Look at the item's `reason` field, where Anthropic Sandbox Runtime (srt) gives the removal command. Run it as the object's owner or from an elevated prompt. The command depends on the item's `entry` field. For an `explicit` entry, one on the object itself:

```
icacls "<path>" /remove:g "*<sandbox group SID>"
```

For an `inherited` copy, handed down from a directory above:

```
icacls "<path>" /inheritance:e
```

In either case, finish by running the profile grant again:

```
srt-win profile grant
```